**HTTP 401 and HTTP 403 compared**

HTTP 401 and HTTP 403 both concern the API key on Claude Managed Agents (beta) endpoints, but they report different conditions. A 401 carries the error type `authentication_error` and means that the key is invalid or absent. A 403 carries `permission_error` and means that the key lacks permission for the operation attempted. The key itself is sent in the `x-api-key` header or as `Authorization: Bearer <key>`.